**Clearing a thread's extra context while keeping its messages in Claude Tag**

Suppose Claude's session for a thread has picked up context you want gone, while the messages in the thread still matter. Claude Tag can swap in a new session for that thread, and the new one reads the thread again. Content that appears in the messages carries over, and anything the previous session held beyond them is dropped. To do this, send `@Claude !restart` inside the thread itself rather than at the channel's top level.